A developer building on the Claude Platform OAuth beta receives an access token for a newly linked customer and wants a refresh token alongside it. The access token is what `auth.claude.com` returns for a connection, meaning the record that ties the customer's Claude organization to one of the developer's user profiles. The refresh token comes with one particular value, so that value is the thing to look for when an integration needs both tokens. It is `offline_access`.